Signing in with Claude, in beta on Claude Platform, is a login feature and nothing more. When a user approves a sign-in, the app gains no ability to use Claude on that user's behalf and no ability to bill the user. Payment is handled elsewhere: Linked billing, a separate feature, lets customers pay for the Claude usage in a developer's product.